At a travel-booking company that reaches Claude through Google Cloud in the Anthropic managed setup, site reliability engineer Sofia has to retire a staging workspace. She already uses `gcloud` daily and would like to authenticate with it.

On Google Cloud (Anthropic managed), the beta Archive Workspace call is a POST to `claude.googleapis.com`, authenticated with a gcloud access token:

```bash
curl https://claude.googleapis.com/v1/projects/$ANTHROPIC_GOOGLE_CLOUD_PROJECT/locations/global/claudeOrganization/invoke/v1/organizations/workspaces/$WORKSPACE_ID/archive \
    -X POST \
    -H 'Content-Length: 0' \
    -H 'anthropic-version: 2026-10-21' \
    -H "Authorization: Bearer $(gcloud auth application-default print-access-token)"
```

The URL starts with her project, `$ANTHROPIC_GOOGLE_CLOUD_PROJECT`, followed by `locations/global/claudeOrganization/invoke`, and then the usual `/v1/organizations/workspaces/$WORKSPACE_ID/archive` path. The request has no body, which `Content-Length: 0` declares. The bearer token comes from `gcloud auth application-default print-access-token`, which the shell runs inline when Sofia executes the command.